Who owns a plugin, who created it and what it bundles all arrive in one Claude Enterprise Plugins API list entry. For the example plugin `sales-toolkit`, ownership is `owner` `{"type": "organization"}` with a `marketplace_`-prefixed `marketplace_id`. The creator is `created_by`, of type `api_actor` with an `apikey_`-prefixed `api_key_id`. A `skill` and an `mcp_server` (with a `null` `description`) fill `components`. A passed scan appears as `content_scan` with status `completed`, assessment `pass` and reason `null`. `organization_installation_preference` is `"available"`, `organization_installation_preference_inherited` is `true`, and `reach` is `"remote"`. Entries come in `data`, beside a `next_page` token starting with `page_`.